The Claude app can research and build a day-by-day itinerary once a user has chosen a destination, continuing the same conversation in which the options were compared. The user can specify what to include. An example prompt is: "I've decided on Kyoto! Can you create a 7-day itinerary with specific recommendations for temples to visit, neighborhoods to explore, restaurants for each meal, and day-trip options? Include approximate costs and booking information."